The orchestrator strategy on the Claude Platform has a frontier model run the loop and delegate the bulk work. The frontier model plans, dispatches the pieces and synthesizes the results. It fits work that fans out over files, documents or cases that are independent of one another, particularly when there is more of it than one context window holds. Frontier cost scales with how hard the pieces are to coordinate.